**Bottlenecks that follow higher code throughput: the DoorDash case**

When coding agents raise the amount of code that a company ships, pressure can move to other parts of the engineering process. Andy Fang, DoorDash's co-founder and CTO, described several such pressures in Anthropic's Office Hours interview with Claude Code creator Boris Cherny.

The first falls on the individual. Cherny said that fast prototyping and iteration made this the most fun he has ever had coding, but that keeping many agents running forces constant context switching, which is hard. Fang agreed that the work is very mentally taxing at times.

A second pressure appears in the pipeline. With more code being shipped, people at DoorDash complained about how long merges take, and Fang said that many CI/CD (continuous integration and delivery) processes needed to be reimagined or overhauled.

Review is the third. DoorDash invested in AI code review agents to make reviewing easier. Fang reported, however, that the sheer amount of code led people to rubber-stamp reviews on the basis of whatever the agent told them.

Security is the fourth. Fang said that far more security-related issues were cropping up, across the industry and not only at DoorDash, so AI also needs to help catch them before code ships to production. He called the effort to keep pace with rising capabilities and throughput a "cat and mouse game."

One of Fang's management goals bears on spotting such obstacles. He asked every engineering manager to get production code merged personally, not merely a local prototype, because doing so reveals both model capabilities and the things that block or slow engineers.